`client.beta.environments.work.*` is the SDK namespace that holds the monitoring and control methods for the work queue of a Claude Managed Agents self-hosted environment. `stats(environment_id)` returns queue statistics, and `stop(work_id, environment_id=)` stops a work item and returns `work.state`. In Python:

```python
stats = client.beta.environments.work.stats(environment_id)
work = client.beta.environments.work.stop(work_id, environment_id=environment_id)
print(work.state)
```

Both beta methods authenticate with `x-api-key`, not the environment key. Run them outside the worker host so that the organization-scoped key isn't exposed to agent tool calls.